The Cobrowse SDK skill in the partner-built Zoom plugin for Claude gives three factors for choosing between a CDN (content delivery network) integration and an npm integration of Zoom Cobrowse. The first is how much UI control you need. The second is whether you host your own agent experience. The third is your deployment and CSP (Content Security Policy) constraints. The plugin is published in Anthropic's knowledge-work-plugins repository.